A frontend developer, Ingrid, is migrating a dashboard codebase to a language whose type checker, `tsc`, costs very little to run. Blocking her agents from using it seems wasteful, and she wonders whether the default ban really applies to her.

The Claude Code Migration Kit makes an exception for this case. Its `templates/settings.json` includes compiler deny rules that keep builds out of the translation loop, but if the target's typecheck is cheap, as with `tsc` or `go vet`, the kit says to delete those rules and run the typechecker inside the loop. The principle is "every referee has a price, and the price decides its position."

Ingrid opens `.claude/settings.json` in her repo, deletes the compiler rules and lets the typechecker run in the loop. A project with an expensive build keeps the rules and compiles once per round in Step 4.